Code that deletes old turns whenever it sees a summary block can lose history. On the Claude Messages API, automatic summarization may return its block with no summary inside, and in that outcome nothing has been compacted and the API disregards the block. The earlier messages are still needed and must stay in the list. The signal is a `null` value in the `content` field of the `compaction` block returned by threshold compaction (beta `compact-2026-01-12`).